`messages[0]` can never hold a mid-conversation system message in the Claude API. That term means a `{"role": "system", ...}` entry inside `messages`, which some models accept as an operator instruction and others reject with a 400. Beyond the ban on the first position, the entry has a rule about its predecessor. It must follow either a user message or an `assistant` message that ends in server-tool use. An `assistant` message that ends any other way does not qualify as the preceding entry.